**Q: If I tell roadmap-update that an item is blocked, it just changes the label and moves on, doesn't it?**

No, it goes further for that status. The roadmap-update skill in Anthropic's Product Management plugin tells Claude to ask for two things whenever an item is marked "at risk" or "blocked": the blocker and the mitigation plan. Those two statuses belong to a set of six options that the skill offers for updating existing items, namely not started, in progress, at risk, blocked, completed and cut. The request for a blocker and mitigation plan is specified only for "at risk" and "blocked".